Static tools often miss certain vulnerabilities, and Anthropic says Claude catches these by reading source code as a researcher would, reasoning about whether a flaw is reachable and whether it is exploitable. To help cut false positives, every finding is checked again in a separate triage pass. Anthropic offers this vulnerability detection inside Claude Security and as the open-source Vulnerability detection agent.